**Two defaults that outlast a subagent list**

A lead agent with a short roster can still start background work involving many agents, and can still invent an unsaved helper for a task. In Claude Managed Agents (beta), both abilities are on from the start for the `multiagent_20261001` type, which Amazon Bedrock lacks. The first is dynamic workflows and the second is inline agents, and you have to switch off each one separately if you don't want it. Neither is affected by filling in `subagents.predefined_agents`, which only names saved agents available for delegation.